**Help, I asked Voyage AI for binary embeddings and expected 1024 zeros and ones. I got 128 integers, some of them negative. Did the request truncate my vector?**

Nothing was truncated. On supported Voyage AI models, setting `output_dtype` to `binary` or `ubinary` quantizes each embedding value to a single bit, and those bits are returned bit-packed, eight to each 8-bit integer. The list is therefore 1/8 as long as the embedding's actual dimension, so 1024 dimensions arrive as 128 integers.

The negative numbers tell you that you chose `binary`, which holds the packed bits in signed `int8` integers. The `ubinary` option holds them in unsigned `uint8` integers. Either way, each integer stands for eight dimensions of the embedding, not one.